A finance operations team keeps shared material in a claude.ai project, and items arrive there by several routes. The developer maintaining their screening server is mapping which routes trigger a request to it.

File checks, the Inference hooks beta for Claude Enterprise organizations, let an AI security server allow or deny these project additions:

- Project documents that a member saves
- Project documents that Claude Code or Cowork on a member's computer writes while signed in with the member's account
- Files, such as a spreadsheet, that Claude saves to a project from the environment where it runs code

Project documents that Claude writes from that code environment aren't included. A spreadsheet saved from there gets checked, while a project document written from there falls outside this coverage. The developer should also note which kind of project the team uses, since the new version of projects isn't checked or isn't always checked.